`## Company profile` in the config of Anthropic's corporate-legal plugin holds basic company details: the name for outputs, industry, status as private, public or subsidiary of a public company, primary jurisdiction of incorporation, legal team size, and who receives escalations. If the user has not shared an authority document to extract details from, they are gathered through direct questions. That questioning is Part 1 of the `/cold-start-interview` skill in the anthropics/claude-for-legal GitHub repository.